**I just started with user profiles. Do I need to create a Google data controls object for each one first, and delete it when I'm done?**

Neither step exists. In the Claude API, every user profile already has one `BetaGoogleManagedDataControls` object, and you are limited to reading and updating it; creating or deleting it is not possible. The object holds the profile's encryption key settings and storage bucket settings for Claude on Google Cloud's Agent Platform, and its `type` is always `"google_managed_data_controls"`. To read it, use the beta endpoint `GET /v1/user_profiles/{user_profile_id}/providers/google/data_controls` with `google-managed-data-controls-2026-09-01` in the `anthropic-beta` header.